**Our team keeps several skills inside one Claude plugin folder. Can I check their frontmatter through the plugin rather than going skill by skill?**

Yes. When a skill sits inside a plugin folder, run this in your terminal:

```bash
claude plugin validate ./my-plugin
```

As part of validating the plugin, the command parses the frontmatter of each skill, which is the YAML block at the top of `SKILL.md` holding the skill's `name` and `description`. Any `SKILL.md` whose frontmatter can't be parsed gets reported. A plugin that passes produces the message `✔ Validation passed`. To check a skill's frontmatter against the Agent Skills specification itself, use `skills-ref validate` on the skill directory.